# Lab exercise: encode the platform support lists in Python

Compaction and preserved thinking lets thinking blocks stay valid in the turns kept after a compaction block, which is the summary the API writes of older messages. It is a beta feature for select models, used through the Messages API with the `compact-2026-09-04` beta header. Because support varies by platform, a startup check can catch an unlisted pairing early. This Python table uses display names and makes no API call.

```python
WIDEST = {
    "Claude Fable 5.2", "Claude Fable 5.1",
    "Claude Mythos 5.2", "Claude Mythos 5.1",
    "Claude Opus 5.6", "Claude Opus 5.5",
    "Claude Sonnet 5.6", "Claude Sonnet 5.5",
    "Claude Haiku 5.5",
}
SHARED = {"Claude Opus 5.5", "Claude Sonnet 5.5", "Claude Haiku 5.5"}

SUPPORT = {
    "Claude API": WIDEST,
    "Claude Models on Google Cloud (Google managed)": WIDEST,
    "Microsoft Foundry (hosted on Anthropic)": WIDEST,
    "Claude Platform on AWS": WIDEST - {"Claude Mythos 5.2", "Claude Mythos 5.1"},
    "Amazon Bedrock": SHARED | {"Claude Fable 5.1"},
    "Microsoft Foundry (hosted on Azure)": SHARED | {"Claude Sonnet 5.6"},
}

for platform, models in SUPPORT.items():
    print(platform, len(models))
```

The loop prints 9 for the first three platforms, which reuse `WIDEST` because they share one list, the broadest available.

Claude Platform on AWS prints 7. Subtracting the two Claude Mythos models leaves both Fable versions, both Opus versions, both Sonnet versions and Claude Haiku 5.5.

The last two rows each print 4, yet their sets differ. Both start from the three models in `SHARED`. Amazon Bedrock then adds Claude Fable 5.1, while Azure-hosted Microsoft Foundry adds Claude Sonnet 5.6.

As a follow-up, write a function that takes a platform and a model name and raises an error when the model is absent from that platform's set.